**Rate limit pools for Claude Fable 5.2 and Claude Mythos 5.2**

*During migration we'll run old and new versions side by side. Will 5.2 traffic eat into the same rate limit as 5.1?*

That depends on the model family. Claude Fable 5.2 gets a rate limit of its own. Claude Fable 5.1 and Claude Fable 5 draw on a combined limit, and Claude Fable 5.2 sits outside it, so your new Fable traffic is counted separately from those two.

Mythos is pooled. Claude Mythos 5.2, Claude Mythos 5.1, and Claude Mythos 5 all fall under one combined limit. Running Claude Mythos 5.2 alongside an earlier Mythos version means their requests count against that single shared limit.